**Q: I'm on Windows and new to all this. Can I put the `ant` CLI in WSL, log in there, and then run my script from the Windows side?**

The first half of that plan works, but change the second half. On Windows you can install Anthropic's `ant` CLI inside Windows Subsystem for Linux (WSL), using the same curl command that macOS and Linux users run:

```bash
curl -fsSL https://platform.claude.com/install/ant.sh | sh
```

Once you have signed in with the CLI inside WSL, run your code inside WSL as well. That way the code finds your sign-in. Keep both steps in WSL, for example when you sign in with the `org:admin` scope and run a script that manages your Claude Console organization.